A teacher projecting a check on slides needs a separate guide that repeats every item exactly as its slide words it, gives the answer and interpretation table for that item, and says what to look for. Those are the teacher template's sections, and Claude is instructed to put them in a Claude Doc made according to Claude Docs' own instructions. Without Claude Docs functionality, the fallback is the teacher `.html` file. This is how the slides path of Anthropic's `k12-check-for-understanding` skill handles the guide.